While refactoring a payments library at her terminal, Amara let a helper agent run the full test suite alongside her conversation. She had expected its command to hold until its longer timeout, but it was shifted aside after three minutes, and she wondered whether a setting had been ignored.

Nothing was ignored. In an interactive Claude Code session, a command run by a background subagent, a helper that works in its own context window, can move to the background after 3 minutes, ahead of its timeout. The result then includes this line:

```
Command was moved to the background (ID: <id>) after running for 180s
```

The tests are still running as a background task. Amara can use `/tasks` to list background tasks and stop this one if she no longer needs it.